**`requires_action` or `end_turn` with Managed Agents async tools?**

*My thread went idle in a Claude Managed Agents session with async tools (beta). How do I tell whether it needs something from me, and what?*

Check the stop reason. `requires_action` means that a call is waiting on you and no other work can proceed until an answer arrives. The `stop_reason.event_ids` array lists all calls waiting on you at that point in time.

`end_turn` appears in two cases. In the first, the agent is waiting, none of its scripts is open, and it has nothing left to read. In the second, you interrupted the agent. Going idle after a stop such as the budget is a separate case with its own rules.